`can't be verified and was not run`, `Claude can't use tools in its working folder` and `Claude couldn't use a tool in its working folder` are three Claude Code messages that share one recovery step. If any of them keeps happening, start a new session. The message itself suggests where, so read it and begin the new session in that place.